**Q: How should I lay out the folder for a Clinical Trial Forecast run, and is there a quick way to grab a trial's record?**

A run folder for Anthropic's Clinical Trial Forecast skill has three parts: `uploads/records/` for ClinicalTrials.gov records, `uploads/docs/` for documents, and `outputs/` for the results. One command creates them all:

```
mkdir -p ~/trial-forecast/uploads/records ~/trial-forecast/uploads/docs ~/trial-forecast/outputs
```

A single record can be fetched with curl from `https://clinicaltrials.gov/api/v2/studies/<NCT id>?format=json`, where the NCT id is the trial's ClinicalTrials.gov identifier. The README's example saves one straight into the records folder:

```
curl -o ~/trial-forecast/uploads/records/NCT01234567.json "https://clinicaltrials.gov/api/v2/studies/NCT01234567?format=json"
```

Replace `NCT01234567` with the id of the trial you want, in both the file name and the URL.